**Our console settings aren't reaching one developer's Claude Code. How do I see what's going on, and how do I avoid surprises next time?**

Start Claude Code on that machine with a debug log:

```bash
claude --debug-file <path>
```

Then open the log and search for `Remote settings`, which is the way to debug delivery of server-managed settings (the configuration that Team and Enterprise clients fetch from Anthropic's servers).

For future changes, validate the new payload on a test machine before it goes out to the organization:

```bash
claude doctor
```

If Claude Code applies nothing from a payload because every setting fails validation, `claude doctor` is one of the places that reports the failed load and its cause.